**Q: Everything I type into MCP Inspector Server Settings ends up in the secret store, right? Including custom headers?**

Headers are the exception to what you're assuming. The MCP Inspector web client saves headers in the catalog, the file that holds your server list, exactly as you wrote them. If you put a token in a header, that token sits in the catalog file.

Two kinds of values from Server Settings do go to the secret store: OAuth client secrets, and the `env:` values of stdio servers. A footer at the bottom of the Server Settings dialog names the secret store in use, so you can see it where you type a secret.